Task 1 of the initiating-coverage skill in Anthropic's anthropics/financial-services repository is Company Research, the first of five tasks that produce an equity research initiation report. Its only prerequisite is a company name or ticker. The task researches the business, its management and its industry. The deliverable is a research document of 6-8K words, supplied as a .md file and accompanied by nothing else.